**Which Haiku, Fable, and Mythos model IDs can I pair with skills in Claude Managed Agents? I'd guessed Haiku was left out.**

Haiku is included. For skills in Claude Managed Agents (beta, header `managed-agents-2026-04-01`), these are the supported IDs in the three families:

| Family | Model IDs |
| --- | --- |
| Haiku | `claude-haiku-5-5`, `claude-haiku-4-5-20251001` |
| Fable | `claude-fable-5-2`, `claude-fable-5-1`, `claude-fable-5` |
| Mythos | `claude-mythos-5-2`, `claude-mythos-5-1`, `claude-mythos-5`, `claude-mythos-preview` |

The older Haiku ID carries a date suffix, so copy it in full. Put the ID in the `model` field when you create the agent, alongside its `skills` array. A number of Opus and Sonnet models are supported as well.